To see what configuration Claude Desktop actually read on a device meant to connect to Claude for Government, export a diagnostic report through **Help** > **Troubleshooting** > **Generate Diagnostic Report** > **Export to file**. One file in the resulting `.zip` gives the configuration's origin, the configured or default value of every key with secrets redacted, and a `Parse errors` list for items the app couldn't parse. That file is `managed-config.txt`, and its absence from the report tells the administrator that the app received no configuration at all.